A data analyst is working through the Claude Academy course "Introduction to Model Context Protocol". In the course's CLI application she begins a question with "What's in the @..." and wonders which part of the system notices the symbol and goes to fetch the document.

The application code does it. When a user types something like "What's in the @...", the code recognizes the input as a resource request. A resource, in the Model Context Protocol (MCP), is information that a server exposes so that it can be placed straight into a prompt. The code sends a ReadResourceRequest to the MCP server, and the server returns a ReadResourceResult with the content. The AI model doesn't need a tool call to reach the document.